A new hire named Felix inherits a chat bot on his second day. He is asked to explain which files deal with an incoming message, from the first request to the moment the agent receives it.

The bot is the Slack × Claude Managed Agents quickstart (`managed-agents/slack` in anthropics/claude-quickstarts), which forwards Slack @mentions to an agent that Anthropic runs. Three files cover the inbound path:

- `src/main.ts` holds the Bun server and its routes.
- `src/slack-events.ts` verifies the Slack signature, handles `url_verification` and does a fire-and-forget kickoff.
- `src/agent.ts` calls `sessions.create` and sends a `user.message` with routing metadata.

That metadata consists of `slack_channel` and `slack_thread_ts`, the bridge's only routing state. Felix can read the files in this order: routes in `src/main.ts`, Slack checks in `src/slack-events.ts`, and session creation in `src/agent.ts`.